`com.anthropic.models.messages` and `com.anthropic.models.beta.messages` are the type packages behind the two message paths of the Anthropic Java SDK for the Claude API. The first serves `client.messages()`, which handles non-beta features. The second serves `client.beta().messages()`, which handles beta features. Among tool features, the memory tool, tool search, web search, strict tool use and programmatic tool calling are non-beta and use the first path. The MCP connector is beta and uses the second. Both packages define a `MessageCreateParams`, so the import has to match the path being called.